Adding and removing Levels entries from a Claude chat is reflected in eight tool names, four that begin with `delete_` and four that begin with `create_`:

```
delete_check_in_answer
delete_log
delete_manual_lab_results
delete_saved_food
create_custom_food
create_food_log
create_log
create_recipe
```

Their names refer to check-in answers, Logs (logged entries), manual lab results, saved and custom foods, food logs and recipes. All eight belong to the Levels connector, which is listed in the Claude marketplace and works with a user's Levels glucose, meal and lab data.